Halima, a data analyst, works in Claude Code with a connector to her team's data warehouse. The platform team is rolling out a new query tool this afternoon, and the warehouse server is flaky during deployments. She worries that a hiccup at the wrong moment will wipe out the tools she is using mid-analysis.

One failed refresh will not remove them. The connector is a Model Context Protocol (MCP) server. When such a server changes what it offers, it can send a `list_changed` notification, and Claude Code makes a refresh request in response. If that request fails, Claude Code keeps the tools, prompts, and resources it previously discovered from the server, and holds on to them until a later refresh succeeds.

For Halima, a failed refresh means that her existing tools stay listed, while the new query tool appears only after a successful refresh.